**Q: The plugin-structure skill seems to have well over ten thousand words of docs. I assume all of that lands in context whenever the skill activates?**

No. The plugin-structure skill in the plugin-dev toolkit (anthropics/claude-plugins-official) uses progressive disclosure to manage context, which means its content is split into layers and the deeper ones are loaded only when required. There are three layers. SKILL.md holds about 1,600 words of core concepts and workflows. The references hold about 6,000 words of detailed field references and patterns. The examples hold about 8,000 words of complete working examples. According to the skill's README, the references and examples are loaded only as needed, based on the task.